**Q: I'm new to Anthropic's small-business plugin for Claude. Does its hiring skill for writing job posts come with a list of known mistakes Claude is supposed to avoid?**

Yes. The skill is called job-post-builder, and it is part of the small-business plugin in the GitHub repository anthropics/knowledge-work-plugins. Its reference file, `small-business/skills/job-post-builder/reference/gotchas.md`, names five pitfalls:

1. DocuSign login state.
2. Missing candidate details before entering the browser.
3. Re-asking for context the user already provided.
4. Silently expanding the user's existing format.
5. Inventing compensation figures.

Each pitfall in `gotchas.md` comes with an example of bad behavior, an example of good behavior and a short explanation of why it matters.